At a mid-sized asset manager, the head of research has tried a coding assistant and found that it knows nothing of the way his team has always worked. He wonders how another firm passed its accumulated methods on to such a tool.

Tushara Fernando addressed this in a Code with Claude London session titled "Building signals that trade themselves." Fernando described what made AI-researched trading signals possible inside Man Group, a regulated investment firm. Two things are credited: a governed skills framework and a core data layer. Together they taught Claude Code how Man Group's quants, its quantitative researchers, have worked for decades. The case matches his problem because the session attributes the result to teaching the tool the firm's own practices under governance. A recording is offered on the session's claude.com page, where he can hear Fernando's account of both parts.